**How do I tell the Claude API which chat to delete?**

*Question:* Hi! First time touching the compliance endpoints. I figured I'd name the chat somewhere, maybe by its title? What does the delete call want from me?

**Answer:** It wants the chat's ID, placed in the URL path. The Delete chat compliance endpoint of the Claude API has one path parameter, `claude_chat_id`, which is a string. Its value is the chat's tagged ID, meaning an identifier that looks like `claude_chat_abc123`. Substitute it into the route `DELETE /v1/compliance/apps/chats/{claude_chat_id}`, which gives a request such as:

```
DELETE /v1/compliance/apps/chats/claude_chat_abc123
```

Double-check the ID before sending, because the call permanently deletes that chat with all associated messages and files and cannot be reversed.